# Troubleshooting Claude Managed Agents multiagent setups

These entries apply to the Claude Managed Agents beta, where a coordinator agent delegates to subagents that each run in a separate thread of one session.

### Creating or updating the coordinator fails validation after an agent is added to its roster

Check whether the added agent has `multiagent` set in its own config. Delegation depth is capped at 1, so the session's coordinator is the only agent that delegates. The error occurs with either `multiagent` type. Disabling workflows on the added agent will not clear it. Roster an agent that has no `multiagent` setting.

### A subagent misses an instruction that the user gave the coordinator

Conversation history is not shared between threads, and neither are tools. The filesystem is shared. Have the coordinator include the instruction in its delegated message, or write the material to disk where the subagent can read it.

### Workflow runs appear on an agent that never configured them

Dynamic workflows, the feature that lets an agent start a run for many-piece work, are enabled by default on the `multiagent_20261001` type. Creating the agent on this type, or switching it over, with `workflows` absent or `null` turns them on. If runs are unwanted or cost has to stay down, set `workflows: {"type": "disabled"}`.

### Workflows came back after being disabled

Look through recent updates for `workflows: null`, which re-enables the feature on `multiagent_20261001`. Updates that leave the key out are not the cause, because they keep a disabled setting as it is. Send the disabled value again.